`previous_message_id` points a Claude API cache diagnostics request at an earlier turn, and it depends on a fingerprint stored for that earlier request. On September 9, 2026, the API began storing the fingerprint only when a request included the `diagnostics` object. A request with just the `cache-diagnosis-2026-04-07` beta header was still accepted but left no fingerprint, so a later turn pointing at it reported `previous_message_not_found`. Send `diagnostics` on every turn. The first turn uses:

```json
"diagnostics": {"previous_message_id": null}
```